For an agent expected to keep working over a lengthy job, the prompting topic to search for changes with the model. On Claude Haiku 5.5, the Anthropic guide calls it early stopping in long agent prompts. On Claude Opus 5.6 or Claude Sonnet 5.6, it is grouped as research and long agent tasks. On Claude Fable 5.1, Fable 5.2, Mythos 5.1 or Mythos 5.2, the Fable guides name it finishing long tasks.